# Before and after: repairing a computer-use request for Claude Opus 5.5

This Claude API request fragment was carried over from an older integration. Three of its fields produce a 400 on Claude Opus 5.5.

```json
{"model": "claude-opus-5-5",
 "temperature": 0.2,
 "thinking": {"type": "enabled", "budget_tokens": 2000},
 "tools": [{"type": "computer_20251124"}]}
```

**`temperature`.** The sampling parameters `temperature`, `top_p` and `top_k` are gone from Claude Opus 5.6, Claude Sonnet 5.6, Claude Opus 5.5, Claude Opus 5, Fable 5/5.1/5.2, Opus 4.8 and Opus 4.7. Deleting them is the fix. The single exception is Claude Sonnet 5.6, which can accept a default value before API version `2026-10-21`.

**`thinking`.** The budget form is removed on that same group of models, and `{type: "adaptive"}` replaces it. Claude Opus 5.5 names `"thinking.type.enabled"` as not supported. Swapping in `{type: "disabled"}` fails as well, at every effort level. The small budget here was meant to limit reasoning, so the repair omits `thinking` and lowers `output_config.effort`.

**`tools`.** On the Claude API the error reads `'claude-opus-5-5' does not support tool types: computer_20251124.`, followed by `Did you mean one of` and the accepted types. The toolset that replaces it takes no beta header, `name` or display size.

```json
{"model": "claude-opus-5-5",
 "output_config": {"effort": "low"},
 "tools": [{"type": "computer_toolset_20260801"}]}
```

**Looking ahead.** Claude Opus 5.6 and Claude Sonnet 5.6 return the same `thinking` and `computer_20251124` errors, including on Amazon Bedrock, so these repairs remain necessary after an upgrade. Both models additionally reject `thinking: {type: "between_tools"}`.